**My Zoom webhook server only runs on my laptop for now. How do I get Zoom to send real events to it while I'm still developing?**

Use ngrok, which exposes your local port at a public URL. The webhook server example in the partner-built Zoom plugin (`anthropics/knowledge-work-plugins`) does it in four steps. Install ngrok with `npm install -g ngrok`, start the server with `node server.js`, and run `ngrok http 3000` in another terminal.

```bash
# Install ngrok
npm install -g ngrok

# Start your server
node server.js

# In another terminal, expose to public URL
ngrok http 3000
```

Finally, take the HTTPS URL that ngrok gives you, add `/webhook`, and enter it in the Zoom webhook configuration, for example `https://abc123.ngrok.io/webhook`. It has to be the HTTPS URL because Zoom only sends to HTTPS endpoints.